**Q: Once cim-builder adds its disclaimer page, I can send the CIM straight to buyers without anyone else reviewing it, right?**

No. The cim-builder skill in Anthropic's Investment Banking plugin does tell Claude to include a disclaimer page in the Confidential Information Memorandum (CIM), but it also calls for human involvement. It says to work with legal on the confidentiality disclaimer and any regulatory disclosures, and to get management to review the CIM for factual accuracy before distribution. Customer information has its own rule: sensitive customer data is to be anonymized unless the seller approves otherwise.